**`query_cache` in `VectorDB`**

`query_cache` is a dictionary on the Python `VectorDB` class, the embedding store for schema retrieval in the Claude Cookbook guide "Text to SQL with Claude" (September 23, 2024). It maps each query string to that query's embedding. The `search` method checks it first and calls VoyageAI only for a query that is not yet a key. After adding a new entry, the method calls `save_db()`, which writes the database to disk.

```python
if query not in self.query_cache:
    self.query_cache[query] = self.client.embed([query], model="voyage-2").embeddings[0]
    self.save_db()
```